A team behind a fleet-dispatch backend writes in Rust and reaches Claude through a cloud provider. They plan to add a persistent agent that is created once and reused by ID, and they need to know whether their SDK client can make those calls before they design around it.

The feature they want is Managed Agents (beta), whose methods sit under `client.beta()`, such as `client.beta().agents()` and `client.beta().environments()`. Among the cloud platform clients in the Anthropic Rust SDK, only two have these methods: `platforms::aws` and `platforms::google_cloud`.

The check is therefore a look at which platform client the backend constructs. If it is `platforms::aws` or `platforms::google_cloud`, the Managed Agents methods are available on it. If it is any other cloud platform client of the Rust SDK, those methods are absent, and code that calls them can't be written against that client.